A publisher's Python tool asks Claude for a book-length manuscript analysis and only needs the finished text. The developer's first draft has a loop that glues fragments of the reply together by hand.

That loop is unnecessary with the Anthropic Python SDK. For Messages API requests with large `max_tokens` values, the SDK requires streaming (incremental delivery over server-sent events) to avoid HTTP timeouts, and `get_final_message()` assembles the events into one complete `Message`:

```python
client = anthropic.Anthropic()

with client.messages.stream(
    max_tokens=128000,
    messages=[{"role": "user", "content": "Write a detailed analysis..."}],
    model="claude-opus-5-6",
) as stream:
    message = stream.get_final_message()

for block in message.content:
    if block.type == "text":
        print(block.text)
```

The request here goes to `claude-opus-5-6` with `max_tokens=128000`. The final loop walks `message.content` and reads `block.text` only from blocks whose `type` is `"text"`.